For a Claude Platform on AWS workspace that must never hold a file or a batch, the two-action Zero Data Retention (ZDR) Deny on `CreateBatchInference` and `CreateFile` falls short by seven actions. Three concern files and four concern batches. Append these to the `Action` array of the Deny:

```json
[
  "aws-external-anthropic:GetFile",
  "aws-external-anthropic:ListFiles",
  "aws-external-anthropic:DeleteFile",
  "aws-external-anthropic:GetBatchInference",
  "aws-external-anthropic:ListBatchInferences",
  "aws-external-anthropic:CancelBatchInference",
  "aws-external-anthropic:DeleteBatchInference"
]
```

With all nine actions denied, the policy becomes a complete lockdown.